# Code review: a shell helper that messages a Claude Code cloud session

A teammate submitted this helper for sending a follow-up to a Claude Code cloud session, which is a session running on cloud infrastructure:

```bash
claude --cloud "$SESSION_ID" --fork-session
```

**Comment 1: `-p` is missing.** Running `--cloud <session-id>` without `-p` is what produces `Attaching to an existing cloud session is not enabled for your account.` A message to an existing cloud session goes in `-p`.

**Comment 2: remove `--fork-session`.** That flag cannot fork a cloud session. The command fails with `--fork-session can't fork a cloud session, so nothing was opened or sent.` Since the goal is to message the session that already exists, the flag has no job here.

Suggested replacement:

```bash
claude -p "run the test suite again" --cloud "$SESSION_ID"
```

**Comment 3: tell users what failures look like.** When `claude` runs with `--cloud <session-id>`, with or without `-p`, the CLI starts its errors with `Error: `. A delivery that fails is wrapped as `failed to send message to cloud session <id>: <reason>`, so the part after the ID explains what went wrong.

**Comment 4: say where `SESSION_ID` comes from.** `Session not found: <id>` appears when the ID or URL doesn't match a session the caller can access. The helper's usage text should advise comparing the value with the session's claude.ai/code URL.

**Comment 5: one failure is outside the script's control.** `Cloud sessions are disabled by your organization's policy. Contact your organization admin to enable them.` means the organization's `allow_remote_sessions` policy is off. A message that names a credential the session is using instead is a separate case, tied to cloud sessions using a claude.ai login.